`rtms-meeting-assistant-starter-kit`, `arlo-meeting-assistant` and `videosdk-rtms-transcribe-audio` are the AI integration samples for Zoom Realtime Media Streams (RTMS) named by the `zoom-rtms` skill in the partner-built Zoom plugin (anthropics/knowledge-work-plugins). All three sit under github.com/zoom. The skill describes the first as an AI meeting assistant with summaries, the second as a production meeting assistant with a database, and the third as a Whisper transcription sample.